Extended thinking and research can be used together in Claude. Combining them allows Claude to both plan its approach thoughtfully and execute comprehensive information gathering. Extended thinking is Claude's capability for complex reasoning, and research is its feature for building in-depth reports from multiple sources. Example tasks for the pair include researching emerging technologies for a business proposal and analyzing multiple scientific papers for a research project.